Long sessions are normal for a marketing agency's brand-audit agent, which captures client landing pages in a very large browser window. Short runs pass. Once a couple of dozen captures have piled up, requests to `claude-opus-5` start failing although the capture size never changed.

The agent uses the Claude API's browser use tool (`browser_toolset_20260801`), and the API doesn't downscale images returned in toolset results. Two limits matter. An `image` over the model's image size limits causes an `invalid_request_error`. A stricter per-image limit takes effect once the request holds more than 20 images, and that count includes screenshots and `zoom` images from earlier results in the conversation.

This explains the late failure: a size accepted early can exceed the stricter limit after the twentieth image. The application should resize screenshots itself before returning them, small enough for the stricter limit whenever a session may pass 20 images.